**Adding a third index to a hybrid RAG pipeline**

A team that already runs vector search and BM25 for retrieval-augmented generation (RAG) may later want a specialized domain search, another embedding model, or some other retrieval technique. The requirement for the new index is that it follows the established API by providing `add_document()` and `search()`, just as the existing indexes do. Once it meets that condition, it integrates into the pipeline. This extensibility comes from the modular Python `Retriever` class taught in Claude Academy's "Claude with Amazon Bedrock" course.